When AI has contributed to a piece of work, its author may want to disclose that use in a form that is both transparent and specific. Claude Academy offers help with creating this kind of disclosure in its "Collaborating with AI" collection, through the resource named "Writing an AI diligence statement".